**My job that removes people from RBAC groups came back with a 403 and something about a sandbox. Is that a real error for this Claude API call, or did something else produce it?**

It can come from the endpoint itself. The beta Remove RBAC Group Member endpoint, `DELETE /v1/organizations/rbac_groups/{rbac_group_id}/members/{user_id}`, has an error code named `sandbox_egress_restricted`, which is returned with HTTP status 403. To confirm, look at `error.details.error_code` in the response body and see whether it holds that exact string. It is the only one of this endpoint's own codes that uses 403; the other two use 400. General Claude API HTTP errors are possible as well. The endpoint manages role-based access control groups for Claude Enterprise organizations only.